Game masters using a tabletop campaign manager ask Claude to rewrite their world notes many times in one session. The developer's snapshots are named by date, so each new one overwrites the last. Because the application executes the edits that Claude requests through the text editor tool (`str_replace_based_edit_tool`), it can run this Python function first:

```python
import os
import shutil
import uuid

def backup_file(file_path, backup_dir):
    """Create a backup of a file before editing."""
    # Keep backup_dir outside the directories that Claude can edit
    backup_name = f"{uuid.uuid4()}-{os.path.basename(file_path)}"
    if os.path.exists(file_path):
        return shutil.copy(file_path, os.path.join(backup_dir, backup_name))
    return None
```

Each copy's name is a fresh UUID, a hyphen and the file's base name. When the file exists, the function hands back whatever `shutil.copy` returns. When `os.path.exists(file_path)` is false, nothing is copied and the result is `None`. The folder passed as `backup_dir` belongs outside the directories that Claude can edit.